**Core design principles of Claude skills**

Anthropic's "Complete Guide to Building Skills for Claude" names three core design principles for skills, the folders of instructions that Claude loads: progressive disclosure, composability and portability. Progressive disclosure is a three-level system for loading a skill's content. Composability refers to Claude loading multiple skills simultaneously. Portability means a skill works identically across Claude.ai, Claude Code and the API, provided the environment supports any dependencies it requires.